You can see the versions of a Claude Managed Agents agent without copying its ID by hand. With the `ant` CLI, let the shell capture the first ID from the agent list and reuse it:

```bash
FIRST_AGENT=$(ant beta:agents list --transform id --raw-output | head -1)
ant beta:agents:versions list --agent-id "$FIRST_AGENT" --format jsonl
```

The capture works because `--transform id --raw-output` yields one unquoted ID per line, so `head -1` returns a usable value. `ant beta:agents:versions list` then reads it through `--agent-id`.